# Deciding whether Claude for Word fits a writing job

Claude for Word is the Claude product that works with a person directly in their Word document. Three questions help in judging whether it matches a given need.

**Where does the text live?** If the writing sits in a Word document, Claude for Word meets it there. The collaboration between the writer and Claude takes place in the document itself.

**What state is the text in?** A rough draft that has to become something finished is a job that Claude for Word can be used for. A proposal that still reads like a first attempt, or a report written quickly and never refined, is the kind of starting point from which a writer can work toward a polished, finished document.

**Does the writer want to stay in one application?** Someone who would rather not switch away from Word has a direct reason to choose Claude for Word, because the path from rough draft to finished document can be completed without leaving Word.

When the answers are "in Word," "rough," and "yes," Claude for Word fits the job. A writer who wants to see this use demonstrated before trying it can watch a video tutorial on Claude Academy. Its title is "Claude for Word: Turn a draft into a finished document with Claude," it runs 7 minutes, and its subject is taking a rough draft to a polished result while remaining in Word.